`/ip-legal:portfolio` and `/ip-legal:matter-workspace` are commands in the IP Counsel Plugin from Anthropic's claude-for-legal repository:

```
/ip-legal:portfolio
/ip-legal:matter-workspace
```

The portfolio command is the registration and renewal tracker, showing what's due, what's filed and what needs action. The matter-workspace command manages matter workspaces through new, list, switch, close and none, and it is for multi-client private practice only.